**Old sandbox gone, same tool call back**

A tool call that you meant to cut off can be repeated by a new sandbox on a self-hosted Claude Managed Agents server. This becomes possible when the sandbox is stopped while the agent behind the session is not paused. Get the order right by pausing first and stopping second. The agent to pause is the one that belongs to the session itself, even where that agent is a coordinator.